**Q: What is Claude Cowork, exactly?**

Claude Cowork is a version of Claude that acts on your behalf inside your own working materials. Anthropic's Claude Cowork product guide gives it three abilities. It reads and writes files on your computer. It uses the work apps you have connected. It also runs multi-step tasks for you, meaning jobs that take a sequence of actions rather than a single reply. These abilities work together: you describe the outcome you want, and Claude Cowork plans the steps, executes them, and delivers something tangible across your files and tools.